**Side by side: marketplace billing on Claude Platform on AWS and Claude in Microsoft Foundry**

A finance team that pays for both platforms can reuse most of its month-end process, since the billing pipeline has the same steps. On each platform Anthropic values token usage in USD at the standard per-model, per-feature rates, which match its model pricing table. It then applies any negotiated discount and converts the amount into Claude Consumption Units (CCUs), the marketplace invoicing unit, at $0.01 USD each.

| Item | Claude Platform on AWS | Claude in Microsoft Foundry |
| --- | --- | --- |
| Marketplace | AWS Marketplace | Azure Marketplace |
| Metering | Hourly CCU reports | Hourly CCU reports |
| Invoices | Monthly | Monthly |
| On the bill | One CCU line item on the AWS bill | One CCU line item on the Azure bill |
| Payment | Arrears only, no prepaid credits | Arrears only, no prepaid credits |
| Tax | Handled by AWS Marketplace | Handled by Azure Marketplace |
| Cloud cost tool | AWS Cost Explorer, aggregated CCU | Azure Cost Management, aggregated CCU |

Because both are postpaid, there is no credit balance to buy ahead of usage. Because metering is pre-tax on both, the CCU quantity multiplied by $0.01 USD gives the fees before tax, and the marketplace deals with tax.

Cost visibility is where the platforms differ. Claude Platform on AWS customers get a real-time cost breakdown in the Claude Console, which they open through the AWS Console; AWS Cost Explorer gives the aggregated CCU figure. For Claude in Microsoft Foundry, the view is the aggregated CCU figure in Azure Cost Management.